`skillScanningEnabled`, the Claude Desktop key for security scanning of skills, changed in v20.12914.0 (2026-12-31). With the value `true`, Claude in the Claude tab no longer saved a memory if the security check of the memory's text couldn't be completed. The release also covered skill updates: a skill's previous version stays in use while the new version is scanned.